# Review of a plan for maintaining skills in Claude Desktop for Claude for Government

A team member drafted four steps for maintaining skills, the instruction sets that Claude loads for matching tasks. Each step needed a correction.

**Draft: "Ask Claude in Chat for just the changed paragraph, save it, and undo if it's wrong."**
An update can't be undone, so read the file before confirming. The request should describe the change and have Claude read your skill's `SKILL.md`, write the whole updated skill to a new file named `SKILL.md`, keep the skill's name, and show the file. Then select **Save plugin** (**Save skill** before version 19.39161.0) or **Update** and confirm. Windows needs Claude Desktop 4.16336.0 or later for this.

**Draft: "Edit the checklist file in the skill's folder and keep chatting."**
Reach the folder by opening the skill in **Plugins > Skills** (**Customize > Skills** on earlier versions) and selecting the three-dot menu item that starts with **Show in**. After changing or deleting the file in the highlighted folder, select **View > Reload** (F5 on Windows) in Claude Desktop and begin a new chat.

**Draft: "Store all reference notes as Word files."**
Opening Word files in Chat needs **Advanced file analysis in Chat**, and `.md` or `.txt` files don't. Use text wherever the layout doesn't matter.

**Draft: "Our administrator uploads the skill alone, so no plugin is involved."**
Whether a skill is uploaded in the admin portal alone or in a plugin, members receive it in a plugin. The administrator updates or removes that plugin to change or retire the skill.